**How a custom message travels from one Zoom participant to another**

When a custom message reaches a participant in a Zoom Video SDK session, it arrives through the `onCommandReceived(sender, command)` callback. To get it there, the other participant obtained the channel with `getCmdChannel()` and followed with `sendCommand()` or `sendCommandToAll()`. This sequence is the command channel flow described in the Windows example of the Zoom plugin, which is kept in Anthropic's knowledge-work-plugins repository.

```cpp
void onCommandReceived(IZoomVideoSDKUser* sender, const zchar_t* strCmd) override {
    m_cmdHandler->OnCommandReceived(sender, strCmd);
}
```